A meal-planning app uses `claude-sonnet-5-5` to collect recipes in a browser, limited to two cooking sites. Its network logs still show traffic to ad servers and to a shop that a "buy ingredients" button led to, and the developer assumes the site filter is broken.

The filter works as designed. In the browser toolset (beta, in the Python and TypeScript SDKs), the URL policy is a function passed as `url_policy` (TypeScript: `urlPolicy`), and it checks only the URL in a `navigate` call. A link Claude clicks, a form it submits, a redirect, or an image or script on an allowed page never passes through it, so each can reach a host the policy would refuse.

Block those hosts with egress rules, the outbound network rules on the browser's container. Allow connections only to the hosts the task needs. Rules enforced outside the container can't block loopback.